An action's working logic in the email-agent demo (anthropics/claude-agent-sdk-demos) receives two arguments, the parameters and an `ActionContext`, and resolves to an `ActionResult`. The types for these, together with `ActionTemplate`, come from `'../types'` in a single import at the top of the TypeScript action file. The file exposes that logic as an async function exported under the name `handler`.

```typescript
// agent/custom_scripts/actions/update-my-state.ts
import type { ActionTemplate, ActionContext, ActionResult } from '../types';

export async function handler(
  params: { name: string },
  context: ActionContext
): Promise<ActionResult> {
  // action logic
}
```